Suppose a scheduled agent in Claude Managed Agents (beta) should spend no more than about $20 USD each time it fires. The cap is written in cents as `"2000"`, and every session that the scheduled deployment starts receives its own copy. Spending from earlier runs does not count against later ones, so three runs could total about $60. The setting that provides this per-run bound is the deployment's optional `budget` object, accepted at create or update time in the same form that a session budget uses.